Either of two conditions obliges a developer to supply a privacy policy link for software in Anthropic's directories for Claude: the software collects user data, or it connects to a remote service. What data is collected, how it is used, and how it is retained all need explaining behind a link that is clear and easy to access. Anthropic receives links to every privacy policy that applies, and users are shown those policies as the law requires. This is a developer requirement of the Anthropic Software Directory Policy.